ClassDojo states its mission as "to give every child on Earth an education they love." Anthropic's case study says the education company is working to fulfill that mission through its work with Anthropic, using Claude in its AI tools. ClassDojo envisions an educational future in which AI closes opportunity gaps and makes high-quality learning accessible to all.